**Do images sent to Claude from C# always have to be base64?**

*My understanding was that the Claude API only takes images inline as base64. Is that still the only route in the C# SDK?*

No, base64 is one of three options. In the Anthropic C# SDK, an image is a content block of type `ImageBlockParam`, and its `Source` property accepts any of these types:

- `Base64ImageSource` carries the image data inline, encoded as base64.
- `UrlImageSource` points to the image by its URL.
- `FileImageSource` refers to the image by a Files API id.

An image that lives at a URL can therefore go in as a `UrlImageSource`, and one you have a Files API id for can go in as a `FileImageSource`. Whichever source you pick, the `ImageBlockParam` belongs in the user message's `List<ContentBlockParam>`.